**How do I get one cost figure for a call that had several `/clear` commands?**

*Our chat tool keeps one streaming input `query()` open in the Claude Agent SDK, and users clear the conversation a few times. I'd like a total for the whole call, but the numbers keep starting over.*

Add the last result before each `/clear` to the final result of the call. The running totals restart at every `/clear` (and at `/reset` or `/new`), so the last result before a reset holds the total for the turns since the previous one. With two clears, you add three `total_cost_usd` values: the last before the first clear, the last before the second, and the final one. Skip all other results, including the one the `/clear` turn emits, because a later result supersedes each. The sum is still a client-side estimate.